A graduate student named Tomasz writes a small C++ program with no window, meant to join Zoom meetings as a bot. It compiles and runs, yet none of his event handlers ever execute.

According to the zoom-meeting-sdk-windows skill, in the partner-built Zoom plugin of Anthropic's knowledge-work-plugins repository, his program probably lacks a Windows message loop. The skill calls this loop mandatory, not optional, for the Zoom Meeting SDK for Windows. The reason is that the SDK delivers its callbacks, the handler functions it invokes to report events, through the Windows message pump. Without a loop processing those messages, the callbacks are queued but never fire.

Tomasz needs to add a `PeekMessage()` loop. The skill's guide at `troubleshooting/windows-message-loop.md` explains why the SDK requires it, how to implement it correctly and how to diagnose callback issues.